**`user_id` in Get Plugin Usage**

`user_id` is an optional field in the Claude API's beta Get Plugin Usage response (`GET /v1/organizations/analytics/plugins`). It holds a tagged user identifier such as `user_...`, and it is present only when the request grouped by `user_id`, for example with `group_by[]=user_id`. The same tagged form, as emitted in responses, is what the endpoint's `filter[]` parameter accepts for its `user_id` dimension.